**Q: Enterprise Admin Console sign-in plus a cloud provider. Does Claude Code's Code Mode work?**

Only with certain providers. Code Mode is the experimental Claude Code feature in which Claude writes JavaScript that makes several tool calls in one step. If you reach a cloud provider with an Enterprise Admin Console sign-in, that provider must be Google Cloud's Agent Platform, or Amazon Bedrock without the Mantle endpoint. Bedrock with the Mantle endpoint doesn't qualify under this sign-in, and Microsoft Foundry doesn't either. The usual version rule for cloud providers applies too: you need Claude Code v2.1.331 or later.